**Checking cross-source search and Centralized Management enrollment**

An auditor who wants to know if members can search the sources connected to their Claude organization reads the boolean `ask_your_org_enabled` in the Compliance API's effective organization settings. Admins see this as "Ask your org", unless the organization uses its own name for it.

Enrollment of the parent organization in Centralized Management shows up as a different boolean, `centralized_management_enabled`. An API key restricted to one organization never receives that value, so the call to GET `/v1/compliance/organizations/{organization_id}/settings` needs an unrestricted key to see it.